An IT manager named Leila wants a report showing, for each group of tools that her helpdesk agent has, whether it is on, whether it asks before acting, and which outside server it reaches.

The agent object from Create Agent (`POST /anthropic/v1/agents`) in the Claude Managed Agents beta on Amazon Bedrock holds those answers. In the example response, both toolsets, the built-in `agent_toolset_20260401` and the `mcp_toolset` for tools from an MCP server, return a `configs` array and a filled-in `default_config`:

```json
{
  "configs": [],
  "default_config": {
    "enabled": true,
    "permission_policy": {"type": "always_ask"}
  },
  "mcp_server_name": "example-mcp",
  "type": "mcp_toolset"
}
```

To find the server, Leila matches `mcp_server_name` to the `name` of an entry in `mcp_servers`. There, `example-mcp` has the type `aws_agentcore_gateway`, a connection through an Amazon Bedrock AgentCore gateway, and lists its `gateway_arn`.